A finance manager at a growing company spends her weeks checking numbers and rarely gets to explain what they mean. She wants a first-hand account from someone in a similar seat who changed that. One exists in the article "How Anthropic's finance team uses Claude to shape the narrative behind the numbers," which Anthropic published on May 22, 2026. Its author, Alice Fong, works on Anthropic's corporate finance and strategy team. She describes using Claude to maintain a single coherent financial narrative for the CFO and the board, and says this frees up 10 to 20 hours a week for higher-impact work. The article walks through her quarterly board deck, monthly financial review and financial model work, using Claude Cowork and Claude for Excel.